Guessing the namespace of an error-code class in a Claude API SDK can fail, because classes for different codes might not sit side by side. The way to find one is to search the SDK's source for its name. To learn which names matter for a given call, read the doc comment on that method, which gives a class or constant for every code it can return. For the complete set of codes across the API, the place to look is `ErrorDetails` in the API reference.